The start of a session, the end of a session, the point before a conversation is compacted, and the moment Claude finishes responding each trigger a hook in one Claude marketplace plugin. Those hooks are `SessionStart`, `SessionEnd`, `PreCompact`, and `Stop`, respectively. Three more, `PostToolBatch`, `StopFailure`, and `TaskCompleted`, complete the set of seven that comes with XMemo, the plugin that gives Claude a user-owned memory.